Users who tried to disable hyperlinks in Claude Code with a value of `false`, `no` or `off` once got the opposite result, because those values enabled them. Claude Code 2.1.314 reversed this on October 30, 2026, so that each of the three values disabled hyperlinks. The variable that takes them is `FORCE_HYPERLINK`, as in this example:

```
FORCE_HYPERLINK=false
```